How many tokens did that call use, and how many will the next one need? The Claude API answers these two questions in different places. For a call that has already completed, the figures are in the response, because each response reports the request's consumption in a field named `usage`. For a call that has not yet gone out, an estimate comes from the token counting API.